**Q: Could you walk me through the math for Claude Platform on AWS? Say I send a million input tokens to Claude Opus 5.6.**

Four steps produce the charge, which is billed through AWS Marketplace in Claude Consumption Units (CCUs):

1. Anthropic rates the usage in USD at the standard per-model, per-feature rates from the model pricing table. One million base input tokens on Claude Opus 5.6 cost $4.
2. Any negotiated discount is applied. Assume you have none.
3. The result is converted at $0.01 USD per CCU, giving 400 CCU.
4. Anthropic reports the CCU quantity to AWS Marketplace hourly.

Those 400 CCU join the rest of your Claude Platform on AWS usage on your AWS bill, which shows a single CCU line item.